Drafting next year's work plan, the country director of an aid agency wants a real reference point for how long a trial of AI-built charts took before field staff were actually using them. The International Rescue Committee (IRC) provides one. Its health data visualization pilot in Burkina Faso, which used Claude Enterprise, ran about six months from onboarding to active use, according to Anthropic's customer story on the IRC. The IRC piloted the approach in 2025, deploying Claude Enterprise to frontline health staff and measurement specialists, and Burkina Faso was one of the pilots, supported by an in-kind license from Anthropic. The IRC worked from the Burkina Faso team's list of 15 core indicators and used Claude to create a customized visualization template, rendered as a single HTML file that works offline.